Before building on a Claude Platform feature, a developer has two things to confirm: that the feature is meant for the job at hand, and that it is available where the application will use it. One documentation page lists the platform's features with both pieces of information. Its name is Features Overview, and its address is `https://platform.claude.com/docs/en/build-with-claude/overview.md`.